**I ran `/rewind` in Claude Code and got "No files were restored." Did it undo part of my changes, or nothing?**

It undid nothing. Claude Code shows this error when a `/rewind` code restore fails on at least one file and restores no files at all:

```text
Failed to restore the code:
No files were restored: 1 file failed (backup missing, or the file could not be updated)
```

The parenthetical gives two possible causes: the backup Claude Code needed is missing, or it couldn't update the file. This error differs from `Restored the code, but skipped N files`, a warning that Claude Code skipped some paths. If your error also says `N paths were skipped for link safety`, handle those paths as skipped files, for example by checking whether they are or go through a link.